**No async tools inside a batch**

Batch processing on the Claude API can't be combined with async tools, the Messages API feature in which a tool call can keep running and deliver its result later. Two things mark a batched request as an async one: the wait tool and `status`. A request in a batch that includes either of them ends with an `errored` result. Before moving an existing workload into a batch, check each request for the wait tool and for `status`.